New Claude API functionality sometimes appears first in beta, before it is generally released, for two purposes: gathering early feedback and testing what is new. A request opts in to such a feature by carrying the matching beta header. Java developers using the Anthropic Java SDK express that header as an `AnthropicBeta` value, imported from the `com.anthropic.models.beta` package and added to the message parameters with `.addBeta()`.